A freelance developer building a transcription tool for a podcast network has copied a key and secret from Zoom's portal, and they look correct. Every request is still rejected.

The tool calls Zoom AI Services Scribe, Zoom's product for transcribing files and stored media. The partner-built Zoom plugin in the anthropics/knowledge-work-plugins repository includes a Scribe troubleshooting guide, "Common Drift and Breaks", which lists four likely causes when authentication fails despite correct-looking credentials:

1. The wrong credential pair was taken from the portal.
2. The JWT, the token used to authenticate, has expired.
3. Build-platform credentials were mixed with non-Build Zoom app credentials.
4. The key/secret pair looks valid but is not authorized for AI Services Scribe.

The fourth cause explains why rereading the values may reveal nothing: a pair can be well formed and still lack authorization for Scribe. The developer rules out each cause in turn.